A tool call that was truncated by the `max_tokens` limit, and a turn that paused with the stop reason `pause_turn`, are two situations a tool loop on the Claude API can meet. In Go, one component already covers both: it leaves the cut-off call unexecuted, and it continues the paused turn with no re-send logic in your code. That component is the Go SDK's tool runner, `BetaToolRunner`, which is in beta.